**Telling Anthropic about an S3 bucket from Python**

To declare which Amazon S3 bucket will serve as customer-owned storage for the Enterprise Frontier Safeguards beta, send the AWS account ID, bucket name and region to the Admin API with a display name. In the Anthropic Python SDK the method is `create` under `client.beta.organization.external_storage`. Afterward, read the record's ID from `storage.id` and its state from `storage.status.type`.

```python
client = anthropic.Anthropic()

storage = client.beta.organization.external_storage.create(
    display_name="Claude retention",
    provider_config={
        "type": "aws",
        "account_id": "111122223333",
        "bucket_name": "acme-claude-retention",
        "region": "us-east-1",
    },
)

print(storage.id, storage.status.type)
```